**Approving a command once for a nightly job**

A data scientist, Noor, has Claude run one shell command, read one data file, and check one website each night. She keeps a calendar note to renew the permissions weekly, assuming that they expire.

The note isn't needed. Scheduled tasks (prompts saved with a schedule) in Claude Desktop on third-party (3P) start a new session for each run, so an approval for one run ends with it. A lasting approval, though, can cover built-in tools: a shell command, a file path, or a website. That approval has no time limit. Noor answers each prompt once with the option that lasts, and the task's page lists the approvals under **Always allowed**, where she can remove them.

If the website is on her organization's private network, the built-in browser has separate rules for such sites.